Account setup for Claude Platform on AWS, the Anthropic-operated Claude API billed through AWS Marketplace, has four phases. First, you sign up on the service page in the AWS Console. Second, you complete the setup of your Anthropic organization. Third, you note your workspace ID, which begins with `wrkspc_`. Fourth, you sign in to the Claude Console, where access is federated through AWS IAM.